Planning to have a Fable or Mythos model read a webpage or PDF from its URL? Four Mythos models qualify: `claude-mythos-preview` (on the Claude API and Microsoft Foundry), `claude-mythos-5`, `claude-mythos-5-1` and `claude-mythos-5-2`. Three Fable models qualify too: `claude-fable-5`, `claude-fable-5-1` and `claude-fable-5-2`. These seven IDs are among the supported models for the Claude Platform web fetch tool.